**Questions and Answers for a Firm Considering Addepar MCP**

Addepar MCP is Addepar's MCP (Model Context Protocol) connector, which brings a firm's Addepar portfolio data into Claude. These answers follow its Claude marketplace listing.

**What does setup involve?**
A user authenticates with an Addepar account. Neither API keys nor manual configuration is required.

**How is access to information handled?**
The listing calls the access "permission aware." Its claim is that this helps limit what is retrieved to the information each user is authorized to see.

**How does Addepar differ from account-by-account tools?**
Some tools analyze accounts in isolation. The listing says Addepar differs because it understands the ownership structures and relationships connecting a client's complete portfolio. The stated result is that Claude can provide one consolidated view of a household, spanning accounts and entities and covering public as well as private investments.

**Which tools come with the connector?**
There are 15, grouped here by the words in their names:

- Entities, ownership and user: `get_all_entities`, `search_entities`, `get_ownership_graph`, `get_current_user`
- Portfolio, exposure and performance: `get_portfolio_data`, `get_portfolio_attribute_metadata`, `search_portfolio_query_attributes`, `get_exposure`, `get_performance_attribution`
- Transactions: `get_transactions`, `get_transaction_attribute_metadata`, `search_transaction_query_attributes`
- Private funds: `get_private_fund_cash_movements`, `get_upcoming_private_fund_capital_activity`
- Documentation: `search_addepar_product_docs`